A server that answers `tools/list` under the Model Context Protocol (MCP) 2026-07-28 schema returns more than an array of `Tool` definitions. Besides `tools`, the result also needs a `resultType` string, a numeric cache lifetime in `ttlMs`, and a `cacheScope` of `"public"` or `"private"`. The pagination string `nextCursor` and the `ResultMetaObject` in `_meta` can be omitted, and extra keys are permitted. This shape is named `ListToolsResult`:

```typescript
interface ListToolsResult {
  _meta?: ResultMetaObject;
  resultType: string;
  nextCursor?: string;
  ttlMs: number;
  cacheScope: "public" | "private";
  tools: Tool[];
  [key: string]: unknown;
}
```